# Code review: a token rotation script for the Claude API's Tunnels API

The team's tooling previously used the Admin API endpoints at `/v1/organizations/tunnels`. Those stay available during a migration window, but the Tunnels API supersedes them, so this pull request moves to `/v1/tunnels`. The submitted command:

```bash
curl https://api.anthropic.com/v1/tunnels/$TUNNEL_ID/rotate_token \
    -H 'Content-Type: application/json' \
    -H 'anthropic-version: 2026-10-21' \
    -H "Authorization: Bearer $ANTHROPIC_API_KEY" \
    -d '{}'
```

**Blocking: missing beta header.** The Tunnels API is in research preview and requires `anthropic-beta: mcp-tunnels-2026-06-22`. Please add it, and note in the script that this API may change without a deprecation period.

**Approved: the path.** `POST /v1/tunnels/{tunnel_id}/rotate_token` is the correct endpoint for rotating a tunnel's connector token. `$TUNNEL_ID` should hold the tunnel's ID, a `tnl_...` string.

**Suggestion: fill in `reason`.** The empty body `{}` is valid. However, the endpoint accepts one optional body parameter, `reason`, which takes a string or null, has a maximum length of 1024, and is recorded for audit. A short free-text note explains later why the token changed.

Revised version:

```bash
curl https://api.anthropic.com/v1/tunnels/$TUNNEL_ID/rotate_token \
    -H 'Content-Type: application/json' \
    -H 'anthropic-version: 2026-10-21' \
    -H 'anthropic-beta: mcp-tunnels-2026-06-22' \
    -H "Authorization: Bearer $ANTHROPIC_API_KEY" \
    -d '{"reason": "Scheduled rotation"}'
```

With `-d '{}'` in place of the last line, the command performs the same rotation with no reason recorded.